**Giving one directory group its own connectors in Claude for Government**

Adding a connector for a single directory group, or overriding a connector the group inherited, became possible for two roles in Claude for Government: tenant admins and organization owners. Anyone reading the Compliance API feed began to see these group-level connector changes under new activity types. The controls are on the Group configuration pages, where release 2026.08.26.1 added connector management.